The `thinking` parameter of the Messages API takes a different value on Claude Haiku 5.5. A request that sent `{"type": "enabled", "budget_tokens": N}`, a fixed token budget, to Claude Haiku 4.5 has to switch to adaptive thinking:

```json
{
  "model": "claude-haiku-5-5",
  "max_tokens": 16000,
  "thinking": { "type": "adaptive" },
  "messages": [{ "role": "user", "content": "..." }]
}
```

Response handling is part of the same migration. Code that treats the first content block as the answer should pick blocks by their `type` field.